Pressing Enter halfway through a two-paragraph instruction sends the unfinished text to the agent as a `user.message`. A developer attached to a Claude Managed Agents session through the `ant` CLI avoids that by starting the new line with another key and saving Enter for the finished message. The terminal view of `ant beta:sessions connect` gives two keys for a newline that sends nothing: Alt+Enter and Ctrl+J.